**Working directory of a stdio MCP server**

The working directory of a stdio Model Context Protocol (MCP) server may be undefined, such as `/` on macOS, when an MCP client launches the server from its config, because the client could be started from anywhere. Configuration and `.env` files should always use absolute paths. A server tested directly from the command line instead has the directory where the command is run. This `claude_desktop_config.json` for Claude Desktop uses an absolute path in place of `./data`:

```json
{
  "mcpServers": {
    "filesystem": {
      "command": "npx",
      "args": [
        "-y",
        "@modelcontextprotocol/server-filesystem@2.4.1",
        "/Users/username/data"
      ]
    }
  }
}
```